Connected apps, the outside services like Spotify or Instacart that a person links to Claude, are available in three places: Claude, Claude Desktop, and Claude for iOS/Android. One part of the mobile experience has a different status from the rest. Installing an app on mobile is currently a beta capability, although connected apps themselves are available in the iOS and Android apps.